To find out what files, schemas, or other context data a server offers as resources, a Model Context Protocol (MCP) client asks with a JSON-RPC message like the one below, shown without the `_meta` fields that version 2026-07-28 requires on every request:

```json
{"jsonrpc": "2.0", "id": 1, "method": "resources/list", "params": {"cursor": "optional-cursor-value"}}
```

Pagination and caching are both supported for this discovery step, and supplying a `cursor` value is optional. The method that performs it is named `resources/list`.